Copying a command as written from the Claude Enterprise MCP tunnel leak response is wrong for an install that goes by another install name, which must substitute that name throughout its steps and commands, linked pages included. Other defaults apply when a step gives no different instruction. On Docker Compose, work from the install's deployment directory. On Argo CD or `kubectl apply` (including Kustomize), fall back to the Helm instructions where the tool lacks its own. Those Helm commands assume `values.yaml` and the name `mcp-tunnel`.